Three days of race results have been processed by a marathon-timing company's agents since its servers were upgraded. The new version has a problem that the team can't fix, and nobody wants to give up those three days of records.

For self-hosted Claude Managed Agents, the method that keeps every database record is to redeploy the old release. It works only when the old release accepts the database that the upgrade migrated. The team doesn't need to know the answer in advance: an old release that refuses the database leaves it as it was, and restoring the backup is still possible afterward.

One warning applies to older targets. After a redeploy of 0.16.x or earlier, sessions that the new release served can fail or end, and they can lose their `/workspace` files.